A Claude Messages API response with `content` equal to `[]`, a `stop_reason` of `"max_tokens"` and complete `usage` data is the expected result of a cache pre-warm call. Such a call has the model read the prompt so that cache entries get written wherever `cache_control` breakpoints are placed, and it comes back right away with no generated text. The setting that produces this behavior is `max_tokens: 0`.